A boutique firm has stopped handling patents, and a partner asks the assistant to remove patent work from the firm's settings entirely.

She is using `/ip-legal:customize`, the profile-editing skill of the ip-legal plugin in Anthropic's claude-for-legal repository. One of its guardrails tells Claude never to delete a section of the practice profile. When a user wants to "remove" an IP type from scope, Claude is told to set it to this value and explain what drops out:

```
[Not currently in scope]
```

So the patent entry stays in the profile with that marker, and the partner hears what is no longer covered.

A second guardrail tells Claude to make one change at a time. Taking patents out of scope is handled as a single edit, and Claude is told not to re-ask the whole cold-start interview that originally wrote the profile.